Payroll totals at a small bakery chain don't match the timesheets, and a developer has built a tool that asks Claude to find out why. To get careful work, the prompt tells Claude to write out every calculation, and the bookkeeper then has to dig the conclusion out of a page of arithmetic.

Thinking, a feature of the Claude API, fits this job. It gives Claude a place to work through a problem before answering, much as a person uses scratch paper, and that work stays apart from the answer. Claude itself determines how much thinking each request needs. Reconciling payroll is analysis with several steps, and such tasks, along with debugging and agent work, gain the most.

With the Python SDK and Claude Opus 5.6:

```python
import anthropic

client = anthropic.Anthropic()

response = client.messages.create(
    model="claude-opus-5-6",
    max_tokens=16000,
    thinking={"type": "adaptive"},
    messages=[{"role": "user", "content": "Timesheets show 412 hours, payroll paid 431. Here are the entries: ..."}],
)
```

The bookkeeper sees only the `text` blocks.